**Putting a real `null` on the wire for a fallback's speed**

In client-side fallback, an absent `speed` retries a Claude fast mode request at `"fast"`, whereas a null one removes `speed`, so the null must be sent deliberately. A Ruby developer writes it into the entry hash as `{model: model, speed: nil}`. In Java, the call is `.speed(Optional.empty())`. Rust supplies the value `Nullable::Null`. The Go SDK passes it through extra fields on the entry:

```go
ExtraFields: map[string]any{"speed": nil}
```